**`stop_reason` as the clue to a paused run**

`stop_reason` supplies what `workflow_run.status_idle` leaves out in Claude Managed Agents (beta). That event says a dynamic workflow run is idle, without telling the budget from your interrupt. If the session's `stop_reason` is `budget_reached`, the budget paused the run. While the session reports `requires_action` instead, look for a `session.thread_status_idle` from one of the session's threads whose `stop_reason` is `budget_reached`. Comparing the session's `usage.list_cost` with its budget also works then; the budget's amount is in cents ("500" is $5).